With a brief due soon, an outside trial lawyer has time to check only part of a long timeline before copying facts into her draft. A colleague also suggests removing the bracketed labels so the document reads more cleanly.

The `/chronology` skill in Anthropic's litigation-legal plugin speaks to both points. It says that entries tagged `verify`, meaning `[web search — verify]` and `[model knowledge — verify]`, carry higher fabrication risk than entries drawn from documents and should be checked first. She starts there. The skill also tells Claude never to strip or collapse these provenance tags, because they are counsel's fastest signal about which entries to verify before pulling them into a brief or a statement of facts.